A systems analyst keeps an inventory of the add-ons that her organization connects to Claude, and for each one she writes down the exact operations it exposes. Next on her list is the Epiq Access plugin, which connects Claude to the Epiq Access platform. A tool is a named operation that a plugin makes available to Claude, and the plugin's page on the Claude marketplace names five of them under the heading "Tools":

```
get_my_applications
get_my_projects
get_my_support_tickets
get_my_workspaces
get_support_ticket_details
```

She copies the identifiers exactly. All five begin with `get_`. Four of them continue with `my_` and end in applications, projects, support tickets or workspaces, while the fifth, `get_support_ticket_details`, has no `my_` in its name. Her inventory entry for Epiq Access therefore shows five listed tools, two of which mention support tickets.